An engineering manager, Gareth, has to explain to his director why three developers spend much of their time keeping hand-built service connections alive for the company's Claude assistant. He needs a clear argument for changing the approach and a plain statement of what the team would gain.

Model Context Protocol (MCP) gives him one, because MCP is really about who does the work of creating and maintaining tool implementations. Today his developers do that work. With MCP, the team's server becomes an MCP Client that connects to MCP Servers, wrappers around outside services whose authors have already built the tool schemas and functions. The key benefit is access to sophisticated integrations without building and maintaining all that code in-house. The team keeps the power of tool use, meaning Claude calling tools, with much less development overhead.